# Triage guide: leave it, retry the read, follow a procedure, or ask

Problems with Enterprise Frontier Safeguards (EFS) eligibility on Claude Platform sort into four responses. Before choosing one, establish whether the platform marks customers as eligible itself or whether customers apply to Anthropic directly.

**Leave it alone.** When customers apply directly, the platform has no eligibility list and makes no marks. A 403 error on a mark and a 404 error on the newest list version are expected there, and neither needs a fix.

**Read again with the right betas.** A user profile that shows no EFS status may have been retrieved with a beta whose name starts with `user-profiles-`; some of those omit `programs`. Retrieve the individual profile without them. A profile that seems to lack a mark needs a read that includes `platform-efs-attestation-2026-11-05`, because `policy_attestations` might otherwise be empty. For a direct applicant, only the status re-read applies, since there is no mark to look for.

**Follow Anthropic's procedure.** A 400, 429, or 503 error on the list request or on a marking request belongs here, as does a 404 error on the download of the list's file. Use the steps for downloading the list with the API or for marking each eligible end customer.

**Ask someone.** Who depends on the case:

- A 403 error on a mark, where the platform does mark customers, goes to the Anthropic account team.
- An empty `programs.efs` for a direct applicant, after the re-read, goes to the customer. Their status can be empty until Anthropic approves them, so ask where their application stands.